Get chat messages, one of the Compliance API chat endpoints, is the way to retrieve a chat in the unified Claude experience, its cloud portion included. The remote session list (Claude Enterprise only) also returns the sessions such a chat continues in, labeled `cowork_remote`, so exporting both repeats most of that work. Keep both, since each can hold content absent from the other. User messages in the remote session leave out attached files and long pasted text, usually with no sign that they exist, whereas the chat lists them in `files`.